To see changes in which built-in Artifact types an organization's members can create, read the `updates` array of `ClaudeOrganizationSettingsUpdated` activities from the Claude Compliance API's `GET /v1/compliance/activities`. A change to Claude Docs carries the type `artifact_type_docs_enabled`, and a change to Dashboards carries `artifact_type_dashboards_enabled`. Motion maps to `artifact_type_motion_enabled` and Slides to `artifact_type_slides_enabled`. Design and Design systems have different entries, `artifact_type_design_enabled` and `artifact_type_design_systems_enabled`.